**Office hours: caching for a Claude tutoring app where students pause**

*Our students take minutes to reply. Is prompt caching still the first thing to set up?*

Yes. Enable caching before any other cost lever and trim tokens that the prompt doesn't need. Both steps are free on any Claude model, and caching was usually the largest lever that Anthropic measured, well ahead of narrower options such as an advisor or orchestrator model.

*How is a cached request billed on the Claude API?*

The repeated prefix of the conversation is charged at the cache-read rate, which depends on the model, in place of the input price. The new content of the turn is charged at the 1.25x cache-write rate.

*Why do pauses matter?*

The default cache lifetime is 5 minutes. An automated agent loop sends turns seconds apart and so gets the discount on most tokens every turn. A student may exceed that lifetime, and a miss bills the whole prefix at the write price. Count the gaps between consecutive requests and pick the duration from the result. The general rule favors the 1-hour duration, written at 2x the input price, once about 1 turn in 20 follows a pause of 5 minutes to an hour and few gaps run over an hour. On Claude Fable 5.2, Claude Fable 5.1, Claude Opus 5.5 and Claude Sonnet 5.5, keeping the 5-minute cache warm can cost less.

*Would message threads replace caching?*

No. Threads, in beta, end the resending while a thread lasts and improve time to first token, not cost, so `cache_control` stays on every request. They lack compaction on demand and most context editing, and accept one form of threshold compaction on the Claude API, Claude Platform on AWS and Claude in Microsoft Foundry.